The `anthropic-version` header is a request header that every call to the Claude API must carry. Its value is the API version string, written as a date, that the request is made against. A request that targets the latest version includes this line:

```
anthropic-version: 2026-10-21
```

Developers who use one of Anthropic's client SDKs do not need to add the header themselves, because the SDK sets it for them.